**Publishing needs a public repository** is shown on a plugin's page in the developer portal for Anthropic's directory when the plugin was submitted from a private GitHub repository. Clearing it takes two steps, in order. First make the repository public on GitHub. Then select **Check for new commits** on the plugin's page. The message stays on the page until that is done.